An engineering manager is writing an internal guide to the add-ons his team uses with Claude. For the one that brings screen recordings of bugs into developer tools, he needs the exact names of the tools it supplies.

That add-on is Jam, listed in the Claude Marketplace at claude.com/marketplace/plugins/jam with the purpose of recording the screen and collecting automatic context for issues. Jam's MCP, the piece that delivers a Jam recording to a developer tool, provides six tools:

```
getDetails
getConsoleLogs
getNetworkRequests
getScreenshot
getUserEvents
analyzeVideo
```

Five of the names begin with `get`, and `analyzeVideo` is the one exception. He copies all six into the guide with the capitalization shown, next to a note that a Jam link can be dropped into VS Code, Cursor, Windsurf or Claude.